`memory_versions`, the SDK resource for Memory Versions under a Managed Agents (beta) memory store, has three methods in Python and TypeScript: `list`, `retrieve` and `redact`. It has neither `delete` nor `archive`, and `redact` is what it offers instead. Go names the same three methods `List`, `Get` and `Redact`. As memory store calls, they use the beta header `agent-memory-2026-07-22`, which the SDK sets.

```
client.beta.memory_stores.memory_versions.redact   # Python, TypeScript
client.Beta.MemoryStores.MemoryVersions.Redact     # Go
```